INC-2021.md is one of the fictional incident threads that the anthropics/oncall-kit GitHub repository keeps as test fixtures under `test-fixtures/corpus/threads/`. Its heading marks it "FICTIONAL — test fixture" and dates it 2026-05-08. The thread reads like an incident-channel conversation: alerts-bot reports `runner-capacity` firing, and the responder, Priya Shah, first suspects cloud quota, finds the quota dashboard green, runs checks on the autoscaler and nodes, identifies a stuck autoscaler as the root cause, restarts it, and resolves the incident at +39m.